A reasoning engine at the center of the platform, rather than a chatbot placed over the data, is the role one customer assigns to Claude. The exact words, quoted in Anthropic's case study, are "Not as a chatbot layer sitting on top of our data, but as the reasoning engine at the heart of our intelligence platform." They come from Presien's CEO, Mark Richards.